# `seat_tier_changes_cancelled` (Claude Compliance API activity type)

`seat_tier_changes_cancelled` records that scheduled seat tier downgrades were cancelled. It is returned by `GET /v1/compliance/activities` in Anthropic's Compliance API as a `SeatTierChangesCancelled` object. The object includes an `actor` and the optional fields `type`, `id`, `created_at`, `organization_id` and `organization_uuid`. It has no field that lists the tiers or quantities involved, unlike `seat_tiers_purchased`, which can carry an `item_allocations` map.